**Verifiable answers and a fallback for low confidence**

An engineer using an internal question-answering agent wants a link to check, and when the agent lacks confidence, a team or channel to follow up with is more useful than a guess that needs verifying. In Claude Cowork, the prompt for an "Ask the Company" agent secures both outcomes with wording such as "cite the source, and tell them who to ask if you're not sure." These are the practices of citing every time and naming the owning team or channel.